Developers who know the code execution tool's container-hour charges might expect to pay for both container time and session time when using Claude Managed Agents. Only one time-based charge applies. Anthropic doesn't add container hours to a Managed Agents bill, because that billing model is replaced by session runtime, which meters how long the session stays in the `running` status.